A developer named Tomás wants Claude Code to read his team's Linear tickets so it can write up sprint velocity, and he would like to set this up with one terminal command.

Claude Code has built-in MCP support, and an MCP server is how it connects to an outside tool such as Linear, the project management service. The Claude Code ROI guide in the anthropics/claude-code-monitoring-guide repository adds the Linear MCP server from the command line like this:

```bash
claude mcp add linear -s user -- npx -y mcp-remote https://mcp.linear.app/sse
```

The server is named `linear`, and the command passes `-s user`. After the `--` comes `npx -y mcp-remote https://mcp.linear.app/sse`. Once the integration is active, Tomás can begin report prompts with "Using the Linear MCP," as the guide's examples do.